**Setup ran once for a different Claude Enterprise MCP tunnel before we caught the error, but I doubt we sent it any traffic. Can we skip comparing CA fingerprints?**

No, a setup run for that tunnel is enough to make it the wrong tunnel in your cleanup. After you correct a tunnel domain or ID, any one of three conditions means another tunnel is involved:

- Your install, or a host added to it, used that tunnel's ID or tokens.
- Setup ran for that tunnel.
- That tunnel lists the certificate authority (CA).

You meet the second, so compare the CA fingerprints and then have an Owner revoke the unused credentials on that tunnel's page. Both steps are skipped only when none of the three conditions is true.